**Questions and answers about the Overstappen.nl plugin**

*What is Overstappen.nl?*
It is a plugin with a listing in the Claude marketplace. According to that listing, it helps people compare Dutch energy contracts directly in their chat.

*How does the plugin sum itself up?*
Its Dutch tagline is "Vergelijk en bespaar op je vaste lasten". In English, this means "compare and save on your fixed costs".

*How many tools does it list, and what are they called?*
The marketplace entry for Overstappen.nl has a Tools heading with a single item under it. That one tool is named `compare-energy`.

*What can a user ask it for?*
The listing mentions two things. A user can ask which energy supplier is the cheapest for their consumption, or a user can receive personal advice on switching supplier. The Dutch wording is "Vraag naar de voordeligste energieleverancier voor jouw verbruik of ontvang een persoonlijk overstapadvies", where "verbruik" means consumption and "overstapadvies" means switching advice.

*Does the user need to go somewhere else to get an answer?*
According to the listing, no. It states that both the cheapest-supplier question and the switching advice are handled "allemaal zonder de chat te verlaten", meaning all without leaving the chat.

*Which market does it cover?*
The listing refers to "Nederlandse energiecontracten", so the contracts that Overstappen.nl is described as comparing are Dutch energy contracts.